**How a plugin's remote MCP server becomes usable in each Claude app**

A Claude plugin can name a remote MCP (Model Context Protocol) server by URL in `.mcp.json`, but what happens after installation depends on the app. In Claude Code, the server is loaded along with the plugin. Users on claude.ai or in Cowork have a step of their own to take: every person adds or connects the server and completes its OAuth sign-in. The place to do that is the plugin's page, under **Connectors**.